**A workflow that stays paused after logging in**

Someone whose terminal workflow paused on hitting a usage limit may log in and find that it has not resumed. Typing a prompt ends the pause, and so does the return of the earlier login; the new login alone does not. This is the intended behavior, introduced as a change in version 2.1.327 of Claude Code.